**Q: Shouldn't `client.messages.create()` be fine for making an Excel file with Claude's spreadsheet skill in Python?**

No. Skills support requires the beta Messages API, so call `client.beta.messages.create()`; the `container` parameter that loads a skill exists only there. The code execution tool is mandatory, and three betas enable code execution, file downloads and Skills. This follows the Claude Cookbook tutorial "Introduction to Claude Skills" (October 14, 2025), which needs the `anthropic` Python SDK 0.71.0 or later and defaults its model to `claude-sonnet-4-6`:

```python
from anthropic import Anthropic

client = Anthropic(api_key=API_KEY)
MODEL = "claude-sonnet-4-6"

excel_response = client.beta.messages.create(
    model=MODEL,
    max_tokens=4096,
    container={"skills": [{"type": "anthropic", "skill_id": "xlsx", "version": "latest"}]},
    tools=[{"type": "code_execution_20250825", "name": "code_execution"}],
    messages=[{"role": "user", "content": "Create an Excel file..."}],
    betas=["code-execution-2025-08-25", "files-api-2025-04-14", "skills-2025-10-02"],
)
```

Here `xlsx` is the Anthropic-managed Excel skill and `API_KEY` holds your Anthropic API key.